# Design note: testing Claude against work you have already done

**Problem.** Before handing recurring work to Claude, a person needs evidence that Claude does that work well. Two lightweight methods supply it, and both use completed work as the benchmark.

**Method 1: a simple eval.** An eval, or evaluation, is a systematic test of Claude on a particular type of task, and this one needs no complex infrastructure. Collect 5-10 examples of something you produce regularly. Write test prompts carrying the context you would normally have, run them, and compare Claude's outputs with your examples for key information, tone and style, and omissions. Then adjust the prompts, add examples, or mark the points where human review is essential.

**Method 2: the delegation diligence loop.** This method builds trust for data analysis. Choose an analytical task you perform regularly, locate past data whose analysis you already completed, and have the AI reproduce it. Evaluate, refine and test again. A match with your known results means you can trust the AI on similar future tasks; failure to match means the task should not be delegated.

**Choosing.** The simple eval suits regular outputs such as emails, reports and analyses. The loop is aimed at analytical work where you already know what the data showed.

**Rationale.** Two competencies from the 4D Framework for AI Fluency bear on this testing. Discernment is the critical evaluation of AI outputs, processes, behaviors and interactions for quality, accuracy, appropriateness and areas for improvement. Diligence is responsible and ethical use of AI, which includes choosing AI systems thoughtfully, staying transparent, and taking accountability for AI-assisted work.